# Worked Example: Rebuilding the Cloze MCP Tool List

The Cloze MCP listing in the Claude Marketplace says that a user who is creating contacts, managing leads, prepping a listing or launching a campaign "can do it all via the Cloze MCP Server." That server provides 20 tools, which are its named operations. This exercise reconstructs all 20 names from one family of seven.

**Step 1: Write down the project tools.** The server has seven: `project_add`, `project_change`, `project_count`, `project_find`, `project_find_steps`, `project_tags` and `project_views`. The running total is 7.

**Step 2: Swap the prefix.** The project tools mirror the server's person tools, so replacing `project_` with `person_` in each name yields a real tool every time. The results are `person_add`, `person_change`, `person_count`, `person_find`, `person_find_steps`, `person_tags` and `person_views`. The running total is now 14.

**Step 3: Add the names that sort before both families.** Four tools come ahead of the `person_` names alphabetically: `about_me`, `add_note`, `add_todo` and `full_content`. They bring the count to 18.

**Step 4: Add the names that sort after both families.** Two tools follow the `project_` names, `save_draft` and `timeline`, and they close the list.

**Check.** The sum is 7 + 7 + 4 + 2 = 20, which equals the number of tools shown on the Cloze MCP listing. In alphabetical order, the list starts at `about_me` and ends at `timeline`.